Asked to approve a change that summarizes an agent's history mid-task, a tech lead wants to see real numbers first: when it kicks in and how much is left afterwards.

The change is SDK-based context compaction, enabled with `compaction_control={"enabled": True, "context_token_threshold": 5000}` on `client.beta.messages.tool_runner` in the Anthropic Python SDK (0.74.1 or later). A Claude Cookbook tutorial from November 24, 2025 recorded a run of a five-ticket support agent with that 5,000-token threshold. Compaction fired after turn 16, which had used 4,934 input tokens. The conversation went from 31 messages to 1, and that message held the summary inside `<summary>` tags. Turn 17 then used 1,774 input tokens.

The tags are not parsed; they are there to help guide the model. These figures come from one example run. Teams on Opus 4.6 are advised to use server-side compaction.